**Q: For comments, the Miro connector gives Claude three tools, for listing, replying and resolving. Correct?**

Correct. The Miro connector on the claude.com marketplace lists exactly three tools with the `comment_` prefix: `comment_list_comments`, `comment_reply` and `comment_resolve`.

```
comment_list_comments
comment_reply
comment_resolve
```

The connector's listing also describes a use case called "Act on feedback agentically". In that use case Claude reads and resolves comments, replies in-thread, and converts scattered team discussion into a clear list of action items right on the Miro board. The three comment tools sit among 24 tools listed for the connector in total.